# Worked example: a three-week metrics check in Claude Code

Priya is on the Max plan, works on Linux, and has updated to Claude Code 2.1.330, released November 20, 2026. She wants Claude to pull latency metrics from an MCP server on a recurring basis for 21 days.

**Step 1: does the schedule last long enough?** That release raised the lifetime of recurring scheduled tasks and `/loop` from 7 days to as many as 30, provided their session keeps running. It also made them say when they end. Twenty-one days fits inside the limit, so Priya plans to leave the session open for the whole period.

**Step 2: what about her older task?** She created a similar recurring task before updating. Tasks made before 2.1.330 keep the 7-day limit, so that one will stop well short of three weeks. She creates a new one on the updated version.

**Step 3: will she see charts?** Version 2.1.330 added easel, a built-in mod that charts data on request and under MCP metrics results. It was offered on macOS and Linux for Pro and Max, and for Team and Enterprise where available. Priya's plan and system both qualify. If a chart under each result turns out to be clutter, `/config` lets her switch automatic charts off.

**Step 4: can the task clean up after itself?** Her draft prompt had Claude wipe the working folder with `rm` after each run. The release added approval prompts for more `rm` commands aimed at the working folder, the home folder, the root or a top-level folder, and such commands are refused where nobody can answer. She drops that instruction.